**First move when pulling an agent's grant-based access to an MCP server? Does it kill calls in flight?**

Start with the agent's definition. Under a workload authorization grant (beta) in self-hosted Claude Managed Agents, remove the MCP server's entries and toolsets from the agent. Do the same for each subagent that any version of the agent lists, not just the ones in the current version.

From then on, new calls under the grant fail. A call that's already running isn't guaranteed to stop and can still finish. This is only the first step: action at the authorization server, a restart of your servers, and revoking other vault credentials for that MCP server come after it.